**tres-tx-story: empty transactions and missing USD values**

The tres-tx-story skill in the TRES Finance plugin for Claude Code defines what to display when transaction data is incomplete. If a transaction has no children, meaning no sub-transactions that record individual token movements, only the header is shown, with the note "No asset movements recorded — the tx may be a failed or contract-only interaction." If fiat values are missing, amounts appear without USD, with the note "USD value unavailable for some assets."